To avoid retyping a long model name in every notebook request, you can store it once in a Python variable. The Claude Academy course "Claude with Google Cloud's Vertex AI" does this with the Anthropic Python SDK, and the Vertex AI model ID it stores is `claude-haiku-4-5@20251001`:

```python
from anthropic import AnthropicVertex

client = AnthropicVertex(region="global", project_id="your-project-id")
model = "claude-haiku-4-5@20251001"
```

Later calls refer to `model` instead of the literal string. The value should stay unchanged for the whole course, because lessons on temperature and prefilled assistant messages use settings that newer models reject.